**`/v1/organizations/federation_issuers` in the Claude API**

The path `/v1/organizations/federation_issuers` serves two of the Claude API's Federation endpoints, which manage workload identity federation. A `POST` request is the Create Federation Issuer operation, and a `GET` request is the List Federation Issuers operation.

```
POST /v1/organizations/federation_issuers
GET /v1/organizations/federation_issuers
```

Each of the two requires an OAuth access token with the `org:admin` scope and does not accept an Admin API key.